**Q: I'm new to the browser tools in the Claude Messages API. Some buttons in my screenshots are too small to make out. I heard there's a way to look closer that uses the same coordinates as a normal screenshot. Is that right?**

Yes. The browser `zoom` action does this, and its input type is `BrowserZoomInput`. Given a region of the viewport, it returns a cropped screenshot of that region, scaled up for closer inspection. It is useful for small icons, buttons or text. The region's coordinates are in the same viewport-pixel space as a full screenshot, so positions taken from a full screenshot of the viewport apply to `zoom` without conversion.